Two features power a fantasy football app. Lineup advice runs on Claude Opus 4.6, and short matchup recaps run on Claude Haiku 4.5, both through the Messages API. On game days the advice calls report `"service_tier": "priority"` in the response `usage` object, while the recap calls never do. The developer suspects a bad API setting.

The explanation lies in the company's Priority Tier commitment, its contract for prioritized capacity on the Claude API. Such a commitment is for a specific model version and does not extend across all Claude models. This company's names Claude Opus 4.6, so it does not cover the recaps, although Claude Haiku 4.5 supports service tiers. The `anthropic-priority-*` response headers help confirm it: they appear on `service_tier="auto"` requests to a model with a commitment. Adding a second commitment isn't possible, as this legacy feature is no longer sold.